Telephony and control features of the Zoom Meeting SDK that exist only on Windows are each one step from the meeting service, as charted by the Zoom plugin in the knowledge-work-plugins repository from Anthropic. UI control comes from `GetUIController()` and remote control from `GetMeetingRemoteController()`. Dialing in or out by phone goes through `GetMeetingPhoneHelper()`, while H.323/SIP room systems go through `GetH323Helper()`. Every one of these getters is called on `IMeetingService`.